# Worked Example: Two Queries in One Grafana Call

This example follows the Grafana HTTP API reference in the grafana-api skill of Anthropic's claude-tag-plugins repository. The goal is to fetch the last hour of Prometheus metrics and Loki logs together.

First, list the datasources, sending the token as a bearer header to `${GRAFANA_URL}`:

```
curl -H "Authorization: Bearer ${GRAFANA_TOKEN}" "${GRAFANA_URL}/api/datasources"
```

This call needs datasource read permission, and each entry includes `uid`, `name`, `type`, `url` and `isDefault`. A single datasource is best fetched with `GET /api/datasources/uid/{uid}`. The name lookup, `GET /api/datasources/name/{name}`, requires a URL-encoded name and is deprecated.

Next, send `POST /api/ds/query`, adding `Content-Type: application/json` because the request has a body:

```json
{
  "from": "now-1h",
  "to": "now",
  "queries": [
    { "refId": "A", "datasource": {"uid": "<uid>"}, "intervalMs": 30000,
      "maxDataPoints": 500, "expr": "<PromQL>", "range": true },
    { "refId": "B", "datasource": {"uid": "<uid>"}, "intervalMs": 30000,
      "maxDataPoints": 500, "expr": "<LogQL>", "queryType": "range" }
  ]
}
```

Both queries run in one call because their `refId` values differ. The time bounds could also be millisecond epoch values, given as a string or an int. Query A could use `instant: true` for a point in time. Query B could use the `queryType` `instant`, and Loki also accepts `maxLines`. Other datasources take other fields: Postgres, MySQL and MSSQL use `rawSql` with a `format` of `table` or `time_series`, Tempo uses `query` (TraceQL) and `queryType`, and Graphite uses `target`.

Grafana replies with data frames keyed by `refId`:

```
{"results": {"<refId>": {"frames": [{"schema": {...}, "data": {"values": [[...], [...]]}}]}}}
```

If query B fails, `results.B.error` and `results.B.errorSource` are set and its `frames` is empty.